Approving a path at a Claude Code sandbox prompt doesn't always unlock it. Deny rules for `Read` and `Edit`, along with `denyRead` and `denyWrite` entries, keep blocking regardless. The settings file also matters: an entry in project or local settings restores only the access commands would have had if it weren't there, while one in user settings, managed settings or `--settings` gives reads and `allowWrite`-style writes. These rules govern `sandbox.filesystem.ask`, which requires v2.1.354 or later.